**`ANTHROPIC_API_KEY` and `ANTHROPIC_AUTH_TOKEN` in hooks and MCP servers**

`ANTHROPIC_API_KEY` and `ANTHROPIC_AUTH_TOKEN` still reach hooks and MCP servers while a developer is signed in on a computer whose managed settings set `allowedAdminConsoleOrgUUIDs`. That setting makes Claude Code follow the organization's Enterprise Admin Console during a sign-in. Claude Code may then send requests to the console's connection and leave the key unused, but hooks and MCP servers receive both variables anyway.